# Decision guide: reducing or turning off thinking on the Claude API

The `thinking` request parameter controls whether Claude reasons before it answers, and `output_config.effort` sets an effort level such as `low`, `high`, `xhigh` or `max`. A developer who wants less thinking has to pick the setting by model, because `thinking: {type: "disabled"}` is valid on some models and a 400 error on others.

| Model | Result of `{type: "disabled"}` | What to send |
| --- | --- | --- |
| Claude Opus 5 | Accepted at `high` or below; 400 at `xhigh` or `max` | `disabled` with effort no higher than `high` |
| Claude Haiku 5.5 | Accepted at `high` or below; 400 at `xhigh` or `max` | `disabled` with effort no higher than `high` |
| Opus 4.8, Opus 4.7 | Accepted | `disabled` |
| Fable 5/5.1/5.2, Mythos 5/5.1/5.2 | 400 at any effort | No `thinking` parameter |
| Claude Opus 5.5, Claude Opus 5.6, Claude Sonnet 5.6 | 400 at every effort | No `thinking` parameter and a lower `output_config.effort` |
| Claude Sonnet 5.5 | 400 | `{type: "between_tools"}`, or thinking left on at a lower effort |

Leaving the parameter out does not disable thinking on Claude Opus 5. Thinking is on by default there, so a request without `thinking` runs adaptive thinking.

With thinking off on Claude Haiku 5.5, keep effort constant, since a per-message effort change returns 400.

Under `between_tools`, Claude Sonnet 5.5 does not think before responding, and the short updates it writes between tool calls are returned as thinking blocks. That value does not carry over to Claude Opus 5.6 or Claude Sonnet 5.6, which reject it. Those two models also reject the `{type: "enabled", budget_tokens: N}` form, as Claude Opus 5.5 does, and their `disabled` and `enabled` errors occur on Amazon Bedrock too.